Google Cloud (Google managed) is the Google-operated Claude Code provider within Google Cloud's Agent Platform, formerly Vertex AI. You are on it if you set `CLAUDE_CODE_USE_VERTEX`. It lacks all features that require a Claude subscription, and it also lacks the Advisor (deprecated, turning off starting in January 2027), Channels, the analytics dashboard, server-managed settings, and the `/design-sync` and `/import` commands.